Being told by email that a workspace's spending has hit a particular amount depends on how the Claude Platform organization is billed. If Anthropic bills it directly, the alert can be set up in the Claude Console, on the same Spend limits page that holds a workspace's monthly cap. You pick the amount yourself. The control is labeled **Email notifications**, and it is opened with **Add notification** or **Edit**.